**Q: I'm new to the Anthropic Python SDK. Looping over `client.messages.stream()`, how do I tell Claude's words apart from the arguments it's writing for a tool?**

Check `event.type`. Events of type `"text"` hold text in `event.text`. Events of type `"input_json"` hold a fragment of a tool's input in `event.partial_json`.

```python
with client.messages.stream(
    model="claude-opus-5-6",
    max_tokens=64000,
    tools=tools,
    messages=messages,
) as stream:
    for event in stream:
        if event.type == "text":
            print(event.text, end="", flush=True)
        elif event.type == "input_json":
            print(event.partial_json, end="", flush=True)
```

Those input fragments arrive immediately when the tool definition in `tools` sets `"eager_input_streaming": True`, the Claude API option that streams tool input as it is generated. To get assembled tool inputs, call `stream.get_final_message()`, since the SDK puts them together for you.